Anthropic's Claude Managed Agents service has a workspace restriction under two conditions. When an organization is under Enterprise Frontier Safeguards zero data retention (EFS ZDR, currently in beta), or when it has Anthropic Human Review turned off, the service runs sessions (`/v1/sessions`) only in some workspaces. Either condition alone is enough for the restriction to apply, so such an organization should not assume every workspace can run sessions.